**Q: The poller is up. How do I kick off my first Claude Managed Agents session in the NVIDIA OpenShell quickstart, and how do I tell which sandbox belongs to it?**

Work from the quickstart's directory in `anthropics/claude-quickstarts`, in a second terminal. Read the agent and environment IDs from `claude-lock.json`, the file that `ant apply` wrote, then create the session with a first message (replace the `...` with your prompt):

```sh
agent=$(jq -r '.resources["./agents/openshell-demo.md"].id' claude-lock.json)
environment=$(jq -r '.resources["./environments/self-hosted.yaml"].id' claude-lock.json)
session=$(ant beta:sessions create \
  --agent "$agent" \
  --environment-id "$environment" \
  --initial-event '{type: user.message, content: [{type: text, text: "..."}]}' \
  --transform id \
  --raw-output)
echo "$session"    # sesn_...
```

Note the `sesn_...` ID, because shell variables do not outlive a shell. Each session gets its own OpenShell sandbox, which you look up by session:

```sh
sandbox=$(openshell sandbox list --selector "session=$session" --names)
```